**Order of operations: the opening stages of `/worker-classification`**

The worker-classification skill belongs to the employment-legal plugin in Anthropic's claude-for-legal repository. Once a worker engagement has been confirmed as proposed and not yet begun, the skill directs Claude through these stages in order.

1. **Load context.** Claude reads the plugin's configuration file, `~/.claude/plugins/config/claude-for-legal/employment-legal/CLAUDE.md`. From it come the jurisdictional footprint, any classification history or prior settlements noted, the escalation table, and any house classification policy the team has recorded.

2. **Set the output header.** The work-product header is taken from the `## Outputs` section of the same file and prepended to the output. It differs by user role.

3. **Gather the facts (Step 1).** All intake questions go out together in one block, with a short explanation of why they are being asked, on the reasoning that attorneys give better answers when they know what a question tests. Claude then waits for replies. Anything left unanswered is recorded as a gap, since gaps affect the analysis.

4. **Identify the applicable tests (Step 2).** For each jurisdiction and legal purpose identified at intake, Claude researches the classification test or tests that are currently operative. It cites the controlling statute, regulation or case, notes the effective date of each rule and whether it was recently amended, and verifies that the rule is current. Uncertainty about the present state of the law in a jurisdiction is flagged for attorney verification, and Claude is told not to state a test it hasn't confirmed.

The house policy loaded in the first stage matters in Step 2. If the configuration file records one, Claude applies that policy first and flags any tension between it and the researched test.